A broken "Show Image" placeholder in a design preview is what appears when a short-lived Canva thumbnail has been embedded as a markdown image. Only one kind of link avoids this: a permanent export URL, served from `export-download.canva.com` or obtained with the `export-design` MCP tool, which does not expire. The links that fail are the `design.canva.ai` thumbnails in autofill responses, which last only minutes. This account of the two URL types is given by canva-creator, a skill in Anthropic's small-business plugin.